**`executeWithDegradation(operations, accessToken)`: the scope check**

`executeWithDegradation` is an example function in the authorization-patterns reference of the Zoom plugin for Claude, written for a developer's own backend. It calls `getTokenInfo(accessToken)`, splits `tokenInfo.scope` on spaces to get a list of scopes, and then goes through the operations one at a time. Because the test uses `every`, an operation is permitted only when the token holds all of that operation's required scopes.

```javascript
const tokenInfo = await getTokenInfo(accessToken);
const tokenScopes = tokenInfo.scope.split(' ');

// inside the loop over operations:
const hasPermission = op.requiredScopes.every(
  scope => tokenScopes.includes(scope)
);
```